Finding the participants in a Zoom Video SDK session on Windows takes two hops down the SDK's tree of singleton objects. The local participant is returned by `session->getMyself()` as an `IZoomVideoSDKUser*`, and everyone else by `session->getRemoteUsers()` as an `IVideoSDKVector<IZoomVideoSDKUser*>*`. Those users sit at Level 3 in the Zoom plugin's Windows Video SDK guide. The `session` pointer they hang from is the Level 2 object, an `IZoomVideoSDKSession`, which `sdk->getSessionInfo()` returns from the root `IZoomVideoSDK` singleton.